**How does the Synthflow plugin let Claude Code reach my Synthflow account? Do I have to run a server myself?**

The Synthflow plugin, listed in the Claude plugin marketplace, connects Claude Code to the Synthflow AI voice-agent platform through an MCP server that Synthflow hosts. Because the server is Synthflow's hosted one, the connection goes through Synthflow's service rather than through a server you build. Once connected, Claude can work with the voice assistants on that platform. The plugin also includes skills for reviewing calls and auditing agent prompts, along with a connector for searching Synthflow's docs.